Midway through a long session, a graduate student who uploaded several survey files to Claude Code sees the conversation get compacted. She wonders whether the files she shared, and the outputs saved along the way, come back into the conversation automatically.

As of Claude Code 2.1.333, they do not. Compaction, the step that `/compact` also runs, was changed so that uploaded files, downloads and saved tool results are no longer re-attached afterwards. They remain within reach, though: Claude can read them again when it needs them. If the student's next request depends on one of the survey files, Claude can open that file again at that point instead of having it re-attached after the compaction.